Oskar, a game developer, opens draft pull requests on GitHub as a scratch space for experiments that aren't ready. He doesn't want any agent starting on them, even if a well-meaning colleague asks it to.

PR Steward, the Claude Code agent that pushes fixes to pull requests, has a toggle named **Include your draft PRs**. It appears under **PR Steward** in **Settings > Code** on claude.ai when **Customize** is selected, and it is on until you turn it off.

While the toggle is on, PR Steward works on your drafts in two cases:

* The repository is one that an Owner set to include drafts.
* An Owner set the repository to **Manual**, and someone asks for PR Steward on the draft.

Oskar turns the toggle off, which keeps PR Steward from starting on his drafts in both cases.